**Measuring a pull request in an approval rule**

A Claude Approvals rule can count files at two scopes. For the files that the rule itself matches through `paths`, the facts carry the `rule/` prefix: `rule/files_changed`, `rule/files_added`, `rule/files_removed`. For the entire pull request, the same three names carry `pr/` instead. Checking that every changed file falls inside the rule means comparing the two, as in `"rule/files_changed = pr/files_changed"`. Line counts come from `pr/diff_lines`, which spans the full pull request. A small change can still exceed a line limit, because one image or other binary file may push that number past any threshold.

```yaml
if: "pr/files_changed > 50"
```